**Q: Finance wants to know how we're charged for Claude Platform on AWS compared with Bedrock, and I want to know which dashboard to log in to.**

For Claude Platform on AWS, billing goes through AWS Marketplace. You manage it in two places: the AWS Console and the Claude Console at `platform.claude.com`, which you access through the AWS Console.

Claude in Amazon Bedrock is an AWS-native service, so it is billed as AWS service usage, and you manage it in the Amazon Bedrock console. Tell finance that the distinction is Marketplace billing for Claude Platform on AWS versus native AWS service billing for Bedrock.